**`PORT`, `NODE_ENV`, `NEXTAUTH_URL` and `NEXTAUTH_SECRET`**

`PORT`, `NODE_ENV`, `NEXTAUTH_URL` and `NEXTAUTH_SECRET` are the four "Common runtime keys" in the Zoom Phone environment variable reference of the partner-built Zoom plugin for Claude. They are listed apart from the table of standard Zoom `.env` keys. `PORT` and `NODE_ENV` carry no condition, while `NEXTAUTH_URL` and `NEXTAUTH_SECRET` are each marked "if using NextAuth".

```
PORT=
NODE_ENV=
# if using NextAuth
NEXTAUTH_URL=
NEXTAUTH_SECRET=
```